A company sells a customer-support assistant built on Claude and offers Enterprise Frontier Safeguards (EFS) to the businesses that buy it. Its own engineers and analysts also use Claude every day, and the security lead asks why staff prompts aren't covered by the safeguards that customers get.

Claude Platform handles this with an internal organization. For a company that offers EFS to its customers, the internal organization is a separate organization for its staff's own use of Claude, distinct from the one carrying customer traffic. It can get EFS, which is in beta, under the same EFS terms. That puts staff prompts under the same safeguards as customer prompts.

The company creates or links the internal organization from the Verification Portal, then sets up EFS in a new workspace inside it.